A Ruby text-adventure engine labels its turns `:player` and `:narrator`, stores them as hashes, and passes each one as a single argument to `Anthropic::MessageParam.new`. On Ruby SDK v2 (API version `2026-10-21`), that loader needs two repairs.

The first concerns how the hash is passed. `MessageParam.new` takes keyword arguments only, so the hash has to be expanded with a double splat:

```ruby
hash = {role: :user, content: "Open the door"}
Anthropic::MessageParam.new(**hash)
```

The second concerns the role. In v2 `MessageParam` is a union of three classes, and `.new` returns an instance of the class for the role. It raises an `ArgumentError` when `role:` is absent, and also when the value is anything other than user, assistant, or system. The engine must map its own labels to those roles before it builds a message.